A sales operations director, Devon, is also an admin of his company's Claude Enterprise organization. Before a quarterly review he wants to understand how the organization uses Claude and set that picture beside the records his team keeps on customers and deals.

Smart Reports MCP, announced in beta on Dec 17, 2026 for eligible Claude Enterprise organizations, fits this job. With it, an admin asks Claude in a regular chat how the organization uses Claude. The admin can then compare those answers with data from their own connectors, such as a CRM (customer relationship management system).

For Devon, that means opening an ordinary chat, asking about his organization's Claude usage, and comparing the answers with data from his CRM connector. The feature is off by default, so an Owner must turn it on for the organization and Devon must turn it on in his own settings first.